**Design note: changing instructions, tools and context without editing history**

A long-running agent on the Claude API often needs new instructions, new tools or a shorter context partway through a conversation. On models with preserved thinking, including Claude Fable 5.1, Claude Fable 5.2 and Sonnet 5.5+, rewriting the top-level `system` prompt, the `tools` set or an earlier message invalidates every `thinking` block after the edit. This design therefore treats whatever was already sent as fixed.

**Instructions and tools.** The platform feature for this area is mid-conversation system messages and tool changes. Its vocabulary consists of messages with `role: "system"`, `clear_at`, and the pair `tool_addition` / `tool_removal`. Placing a tool's definition inside a message is a beta capability, available under `inline-tools-2026-09-15`.

**Context length.** Client-side compaction rewrites earlier turns, so it counts as an edit. The check compares the conversation as the client sent it, which means the API's own threshold compaction and context editing never count. On-demand compaction is also among the honoured shapes, under the beta `compact-2026-09-04`.

**Verification.** The prefix check, which matches each block's `signature` against what was sent, involves `prefix_mismatch_behavior` and `input_transformations`. Its result depends on the model, so the design records which model it was tested on. The choice between `"error"` and `"drop_block"` is set explicitly, since defaults differ by model and by surface, and an unset field can mean the check is recorded without being applied. Either way, the service logs `input_transformations` or the 400 responses.